Approve Spend Limit Increase Request, a beta Claude API endpoint, answers a successful call with HTTP 200 and the updated request object. In that object `type` is `"spend_limit_increase_request"` and `status` is `"approved"`. The remaining top-level fields are `id`, `actor` (who submitted the request), `created_at`, `period`, `resolution`, `resolved_at`, `resolved_by` (who approved or denied it), `spend_limit` (a configured cap on metered spend) and `spend_summary` (the member's effective-limit report row).